**Ordering of `tools/list` results in MCP**

`tools/list` is the Model Context Protocol (MCP) method through which a server returns its tools. The 2026-07-28 revision of the MCP specification stated that servers SHOULD return those tools in a deterministic order. It gave two reasons: a deterministic order enables client-side caching, and it improves LLM prompt cache hit rates. The keyword is SHOULD, not MUST.